**Is there a setting on the computer toolset where I declare my display size so points come pre-scaled?**

Scaling is your driver's job, in both the Python and TypeScript SDKs. The beta computer toolset hands your tool methods exactly what Claude sent. On supported models such as `claude-opus-5-6`, every `coordinate`, every `start_coordinate` and both corners of a `zoom` `region` are pixel positions in the screenshots you returned.

When those screenshots match the display's size, the values are usable as they arrive. When the sizes differ, convert in two directions. Map Claude's incoming points from screenshot pixels to display pixels before acting on them. Map the cursor position that `cursor_position` reports from display pixels back to screenshot pixels before returning it.